**Q: How does the agent find out that its workflow run is over? I've searched every stream in my Managed Agents session and can't find the hand-off.**

**A:** You won't find it, because it happens off the stream. In Claude Managed Agents (beta), once a dynamic workflow run emits `workflow_run.status_ended`, the server sends the agent an *ending notice*, and the agent takes a turn on it. The notice is not an event on any stream, so don't wait for an `agent.thread_message_received` from the run.

What you can observe is `workflow_run.status_ended` and then the events of the agent's turn. One exception applies: a run that ended because the session was archived or terminated gets no notice and no turn, and `session.status_terminated` follows instead.